**Agent's created, environment's created. Which call attaches the repo? Python, Claude Managed Agents.**

Session creation. The repository goes into the `resources` list of `client.beta.sessions.create` as an entry of type `github_repository`, alongside the agent ID and environment ID:

```python
session = client.beta.sessions.create(
    agent=agent.id,
    environment_id=environment.id,
    resources=[
        {
            "type": "github_repository",
            "url": "https://github.com/acme/billing",
            "mount_path": "/workspace/billing",
            "authorization_token": "ghp_your_github_token",
        },
    ],
)
```

Here `url` is the repository's HTTPS address, `mount_path` is the sandbox directory it is cloned into, and `authorization_token` is the GitHub token for cloning and pushing. The mount is defined on the session, so the agent definition itself names no repository. Claude Managed Agents is a beta feature, under the header `managed-agents-2026-04-01`.